**No key ring yet, and no resource name at hand?**

An operator preparing a Google Cloud KMS key for Claude's customer-managed encryption keys (CMEK) may already have a key ring, in which case nothing has to be created before the key. If there is none to reuse, this gcloud CLI command makes one:

```bash
gcloud kms keyrings create claude-ring --project=acme-prod --location=us-east5
```

Later, the person adding the key in Claude needs its full resource name, which `gcloud kms keys describe` prints:

```bash
gcloud kms keys describe claude-key --project=acme-prod \
  --location=us-east5 --keyring=claude-ring --format="value(name)"
```